**Q:** Is there a cap on how big a Claude Code skill can get once arguments are substituted in? I pass very large arguments to one of mine.

**A:** Yes, 4,000,000 characters. The limit counts the skill together with the arguments filled into it, so a short skill can still exceed it if the arguments are large enough. The same cap applies to commands and hooks. When the combined total goes over, Claude Code shows this error:

```
This skill, command or hook and the arguments filled into it add up to more than 4,000,000 characters
```

Since the error concerns the sum, look at both parts when you see it: the skill, command or hook itself, and the arguments that were filled in.